In Claude Code, the Claude for Legal dashboard template instructs Claude to write the same HTML dashboard used in Cowork and Claude Desktop to the plugin's outputs folder:

```
~/.claude/plugins/config/claude-for-legal/<plugin>/outputs/dashboard-<topic>-<date>.html
```

The user is then told to open it, with `open <path>` on macOS or otherwise in a browser. The template, from Anthropic's claude-for-legal repository, also calls for a markdown version with Unicode block charts for the summary stats, because some users are in a terminal and won't open a browser.